The Pylon integration for Claude devotes five of its ten tools to support issues, the customer issues handled on Pylon's customer support platform. As listed in the Claude Marketplace, they are `create_issue`, `get_issue`, `get_issue_messages`, `search_issues`, and `update_issue`. The other five tools in the integration deal with accounts, contacts, and users.